A warehouse robot controller exposes tools such as "move to shelf" and "pick item" to Claude. The hardware can carry out only one command at a time, so the developer wrote a filter that discards any extra tool calls arriving in the same reply.

The Claude API can enforce the limit itself. Parallel tool use, where Claude calls several tools together, can be switched off with an option added on October 3, 2024. In the request's `tool_choice` field, set:

```
disable_parallel_tool_use: true
```

That setting ensures that Claude uses at most one tool. "At most one" includes zero, so the controller should still handle a reply with no tool call. The option belongs inside `tool_choice`, and it makes the discard filter unnecessary.